Lena, a QA engineer, has a failing test. Her Python script asks Claude on Google Cloud's Vertex AI to count and tells it to halt at five. She expected a 5 at the end of the output, but it is missing, and a stray comma and space remain.

Her script uses a stop sequence, a string that ends Claude's response as soon as it is generated. That string is left out of the returned text. The Claude Academy course on Claude with Google Cloud's Vertex AI shows this case:

```python
messages = []
add_user_message(messages, "Count from 1 to 10")
answer = chat(messages, stop_sequences=["5"])
```

`add_user_message` and `chat` are the course's helpers for adding a user message and sending the request. In the course's example the result is `"1, 2, 3, 4, "`, cut right before the "5". Lena's test should expect no 5, and it should allow for the trailing comma and space.